**Briefing: the Webex Meetings plugin in the Claude marketplace**

Webex Meetings is a plugin listed in the Claude marketplace at claude.com/marketplace/plugins/webex-meetings. The listing carries an "Add to Claude" link for adding the plugin to Claude, and its tagline reads "AI-powered workflows for Webex meetings."

The listing describes the plugin's purpose in a single sentence: "Streamline meeting management with automated scheduling, transcript access, and recaps." That sentence names three benefits, which are scheduling handled automatically, access to meeting transcripts, and recaps of meetings.

Eight tools come with the plugin. A tool here is a named operation that the plugin provides, and every name starts with the prefix `webex-`. In the order the listing gives them, the tools are:

1. `webex-list-meetings`
2. `webex-create-meeting`
3. `webex-update-meeting`
4. `webex-delete-meeting`
5. `webex-get-meeting-status`
6. `webex-get-meeting-summary`
7. `webex-list-recordings`
8. `webex-list-transcripts`

After the prefix, each name pairs a verb with an object. Three tools use the verb "list", and they apply to meetings, recordings and transcripts. Two use "get", for a meeting's status and for a meeting's summary. The other three verbs appear once each: "create", "update" and "delete", all applied to a meeting. Six of the eight names therefore refer to meetings directly, while the last two in the list refer to recordings and transcripts.